**Q: I'm new to tracing Claude Managed Agents. I see `gen_ai.conversation.id` on some OpenTelemetry spans and not on others. Is it just the session ID under another name, and why does it come and go?**

It's a different ID. On Managed Agents session spans, `gen_ai.conversation.id` is a string holding the ID of the session thread that the span belongs to. The session ID itself is in `anthropic.session.id`.

Two cases leave it out. Spans emitted by the Anthropic SDK lack it when they have no thread, unless you set the SDK's conversation ID option (`conversation_id`), which puts your own ID there. Spans emitted by the Claude API lack it for Sessions API requests, other than requests to one thread.